**RBAC Groups API on any Claude account?**

A colleague told me that anyone holding an Anthropic API key can work with RBAC Groups over the API. We aren't on Enterprise. Can we use it?

**Answer:** No, your colleague is mistaken. The RBAC Groups API in the Claude API is limited to Claude Enterprise organizations. That restriction covers the RBAC Groups API as a whole, so it includes the Get RBAC Group endpoint (`GET /v1/organizations/rbac_groups/{rbac_group_id}`, listed under the beta organization endpoints), which fetches one group by its ID. Having an API key is not the deciding condition; the organization has to be a Claude Enterprise organization.